Skills on a local disk and skills delivered by a Model Context Protocol (MCP) server can be consumed in the same way, provided the host application already handles MCP resources as a virtual filesystem. The reason is that serving Agent Skills (directories of workflow instructions with a `SKILL.md`) relies on protocol surface that already exists, apart from three methods: `skills/list`, `skills/get` and `resources/directory/read`, the last being optional. This design is the Skills Extension of SEP-2640, created on 2026-04-23 and kept as a historical record.